**What `max_tokens` counts when thinking is on**

The Claude API's `max_tokens` parameter limits a single response, and with thinking enabled the limit spans more than visible text. Thinking (the reasoning the model does before or alongside its reply) counts against it, and so do tool calls. All three draw on the same cap. Set it low and the request can end before any answer has been written, because the other output has already used up the allowance.